Rerunning a setup script can overwrite values that a Slack channel already stores for Claude. Any setting included in the request takes the new value, while settings left out stay as they were. If the channel below was set up earlier, its `instructions` become "Keep answers brief." and its `model` and `reply_mode` settings are kept.

```python
client = anthropic.Anthropic()
client.beta.organization.claude_tag.slack_channels.create(
    slack={"workspace_id": "T01ABCD2EFG", "channel_id": "C05HJKL6MNP"},
    settings={"instructions": "Keep answers brief."},
)
```

This is how the Python SDK's `slack_channels.create` treats existing channels in the Claude Tag API, the Claude Enterprise beta for configuring Claude in Slack.